**Which values work as a memory's location**

In a Claude API memory store (beta), `/notes/team.md` is a valid location for a memory, while `notes/team.md` lacks the required leading slash, `/notes//team.md` has an empty segment, and `/notes/../team.md` uses the forbidden `..` segment (a `.` segment is also forbidden). `/Notes` and `/notes` differ because case is significant. There must be at least 1 segment and no more than 20, and the whole value needs at least 2 characters. These rules, along with the pattern `^(/[^/ ]+)+$`, govern the memory `path`, such as the one sent to Update a Memory.